# The lua-lsp Plugin for Claude Code

Lua-lsp is a plugin for Claude Code kept in Anthropic's GitHub repository anthropics/claude-plugins-official, in the folder `plugins/lua-lsp`. Its README describes it in one line: "Lua language server for Claude Code, providing code intelligence and diagnostics." Those two capabilities, code intelligence and diagnostics, are what the plugin brings to Lua work in Claude Code.

The plugin's location says something about who looks after it. The repository's top-level README describes `/plugins` as holding "Internal plugins developed and maintained by Anthropic", while `/external_plugins` holds third-party plugins added before submissions moved to claude.ai/directory/manage, along with Anthropic's channel plugins. Because lua-lsp sits under `/plugins`, it belongs to the first group.

Its scope is a single file type. Under the heading "Supported Extensions", the lua-lsp README lists only `.lua`.

For further reading, the README points outside Anthropic's repository to two places:

- The Lua Language Server GitHub repository, at https://github.com/LuaLS/lua-language-server
- The documentation, at https://luals.github.io/

A general caution in the repository's top-level README covers the plugins it lists: "Make sure you trust a plugin before installing, updating, or using it." The same note says that Anthropic does not control what MCP servers, files, or other software are included in plugins and cannot verify that they will work as intended or that they won't change.